A hook that would merely hand an event onward need not run, and Claude Code's engine answers by itself in that case. No chain runs for a `$.env.get` call, or for the engine's own raising of `command.describe`, `tool.describe`, `tool.offer`, `agent.offer`, `agent.report`, `attribution.text`, `prompt.section` or a `vcs` event besides `vcs.diff`, so long as one particular plugin alone hooks the event. For `tool.judge` the engine goes further and does not raise it when that plugin's hook is the only one that could run. The plugin is the built-in copy of the `sec-default` mod.